About a minute can pass between a test request and the Claude Console reporting **Healthy** for a telemetry destination, the OTLP endpoint receiving Claude API spans. The test can be a Messages API request, sent from playground or your own application, or a new Managed Agents session, provided it runs in a covered workspace. The status appears under **Delivery** on the OpenTelemetry settings page, where hovering over **Failing** reveals the last error. Finish in the observability platform by filtering on `service.name` = `claude-platform`.